A meditation app with modest traffic occasionally gets a 529 from the Claude API. The developer suspects the app is sending too much and starts auditing its request volume.

Status 529 has the error type `overloaded_error` and means the API is temporarily overloaded. It can occur when the API experiences high traffic across all users. An organization hitting its own rate limit gets 429 `rate_limit_error` instead.

A second meaning applies if the app uses structured outputs: a 529 can mean the API can't compile the JSON output schema right now, and the response is to retry later.

By default the SDK retries a failed request up to two times, and statuses of 500 and above qualify unless the `x-should-retry` header is `false`. It waits as long as `retry-after` says, or uses exponential backoff from 0.5 to 8 seconds when that header is absent.